**Consistent reports for every user of a Claude-powered app**

A project management app with a Generate report button should give each user a matching result: one structure, one tone, and identical sections in an identical order. A team can reach that consistency without asking anyone to paste a template into a prompt. It uploads the report procedure once and attaches it to the Claude API requests behind the daily status report endpoint. The uploaded procedure that standardizes the whole feature is a Skill.